Mei is adding a capacity screen to an internal Rust dashboard. It should show the limits on API traffic for her whole Anthropic organization and let a team lead adjust the limit for one workspace. She found the organization-wide listing quickly but could not find a way to edit anything from there.

In the Anthropic Rust SDK, rate limits live in two separate resources. `client.organization().rate_limits()` has a single method, `list(RateLimitListParams)`, which calls `GET /v1/organizations/rate_limits` and returns `Page<OrganizationRateLimit>` when awaited. It has no `update`.

The editable limits belong to workspaces. `client.organization().workspaces().rate_limits()` offers both `list(RateLimitListParams)`, returning `Page<WorkspaceRateLimit>`, and `update(RateLimitUpdateParams)`, returning `WorkspaceRateLimit`. Mei fills the read-only panel from the first resource and wires the edit button to the second.

```rust
// Organization level: list only
client.organization().rate_limits().list(list_params).await

// Workspace level: list and update
client.organization().workspaces().rate_limits().update(update_params).await
```